**How to count tokens in a Claude conversation that includes thinking (Python)**

The Claude API's token counting endpoint reports how many input tokens a request contains before you send it. In the Python SDK, the method is `client.messages.count_tokens`. To count a conversation with thinking, pass the `thinking` setting and include the assistant's thinking block, with its signature, ahead of its text block:

```python
import anthropic

client = anthropic.Anthropic()

response = client.messages.count_tokens(
    model="claude-opus-5-6",
    thinking={"type": "adaptive"},
    messages=[
        {
            "role": "user",
            "content": "Are there an infinite number of prime numbers such that n mod 4 == 3?",
        },
        {
            "role": "assistant",
            "content": [
                {
                    "type": "thinking",
                    "thinking": "This is a nice number theory question. Let's think about it step by step...",
                    "signature": "EuYBCkQYAiJAgCs1le6/Pol5Z4/JMomVOouGrWdhYNsH3ukzUECbB6iWrSQtsQuRHJID6lWV...",
                },
                {
                    "type": "text",
                    "text": "Yes, there are infinitely many prime numbers p such that p mod 4 = 3...",
                },
            ],
        },
        {"role": "user", "content": "Can you write a formal proof?"},
    ],
)

print(response.json())
```

The response takes the form `{ "input_tokens": 88 }`.

Two rules decide whether thinking contributes to that number. Thinking from the current assistant turn is included in the input tokens. Thinking from earlier assistant turns depends on the model. Where a model keeps all prior turns, those blocks are counted. Where a model keeps only the last turn, the API removes them, and they add nothing to the total. In the code above, the thinking block sits in an earlier turn, because a new user message follows it.

The `model` argument also selects the tokenizer, the component that splits text into tokens. The endpoint counts under the tokenizer of whichever model ID you supply, so this call measures the conversation as `claude-opus-5-6` tokenizes it. Pass the model that will receive the real request, and use the result to check that the conversation fits that model's context window.